# How to start the Canopy monorepo: Phases 0 and 1

These steps follow the Canopy build plan, the specification for a JIRA-like app found at prompts/canopy/BUILD_PLAN.md in Anthropic's archived repository anthropics/riv2025-long-horizon-coding-agent-demo. They are the opening two phases of a 49-step order, and the plan forbids skipping to frontend UI until Phase 1 and Phase 2 (infrastructure and backend) are finished.

## Set up the workspace (Phase 0)

1. Structure the generated-app/ directory as a monorepo with npm workspaces. The root package.json lists five of them:

```json
{ "workspaces": ["shared", "backend", "frontend", "infrastructure", "e2e"] }
```

2. Add tsconfig.base.json with strict settings.
3. Scaffold every workspace directory with its own package.json.
4. Run `npm install` and confirm that workspace references resolve.

## Write the shared contract (Phase 1)

The shared contract is the set of Zod schemas, types and routes that both the frontend and the backend use. No other code is written before it.

1. Write the Zod schemas in shared/src/schemas/ for common, project, issue, sprint, board, comment and search, with an index.ts there that re-exports everything.
2. Define `z.infer<>` types in shared/src/types.ts.
3. Put the route map in shared/src/endpoints.ts.
4. Re-export schemas, types and endpoints from shared/src/index.ts.
5. Verify that this command passes:

```bash
cd shared && npx tsc --noEmit
```

6. Commit with the message "feat: add shared API contract with Zod schemas".

## Keep later code tied to the contract

The plan calls shared/ the foundation and says that it must never drift. Lambda handlers import from `@canopy/shared` for validation and carry no duplicate types. The frontend API client is typed against shared/endpoints.ts, with "no freestyle types".